Enabling Resumable Messages, a Claude API feature in beta, alters the outcome of a request that reaches the server's time limit. Such a request would otherwise end in a `timeout_error`. With the beta enabled, it ends in an HTTP 200 response whose `stop_reason` is `"server_timeout"`. Some exceptions apply to this behavior. The feature is worth considering for any request that can run up to the server's limit.